**MeisterTask in the Claude marketplace**

MeisterTask has a listing in the Claude marketplace on claude.com, at claude.com/marketplace/plugins/meistertask. The listing presents it as an integration for Claude and summarizes its function in one line: "Create, search, and update tasks, projects, and notes." An "Add to Claude" button appears on the page. MeisterTask itself is described there as a work management platform, and the integration gives Claude a way to act on the tasks, projects, and notes kept in it.